# Reading One Project Tag Key with the Claude Admin API

A project tag key is a tag key that an organization has defined in claude.ai. The Claude API lets an administrator fetch one such key through the Get Project Tag Key endpoint. The endpoint belongs to the Admin API for project tags, which is in beta and open to eligible Claude Enterprise organizations.

The operation is an HTTP GET on this path:

```
GET /v1/organizations/apps/project_tag_keys/{project_tag_key_id}
```

The only path parameter is `project_tag_key_id`. It is a string holding the ID of the tag key, and these IDs carry the prefix `tkey_`. Each call names one ID and returns one tag key.

Archiving does not put a tag key out of this endpoint's reach. Get Project Tag Key retrieves the key whether it is archived or not, so the same request serves both cases.

A successful call returns a `BetaProjectTagKey` object. An example response with status 200 looks like this:

```json
{
  "id": "id",
  "allow_any_value": true,
  "allow_on_chats_and_sessions": true,
  "archived_at": "2019-12-27T18:11:19.117Z",
  "created_at": "2019-12-27T18:11:19.117Z",
  "key": "key",
  "type": "project_tag_key"
}
```

Seven fields appear in this example. Besides `id` and `key`, there are two fields set to `true` (`allow_any_value` and `allow_on_chats_and_sessions`), two timestamps (`archived_at` and `created_at`), and a `type` whose value is `"project_tag_key"`. The values `"id"` and `"key"` are placeholders.

Two requirements apply to every call. The request is authenticated with an organization-level Admin API key that has the `read:project_tags` scope, and it carries the beta header `anthropic-beta: ce-project-tags-2026-10-09`.